**I can't migrate off the V2 session functions yet. Since they were removed in 0.3.142, can I just install something like 0.3.141 of the TypeScript Agent SDK?**

No such in-between release exists, because the version number went straight from 0.2.x to 0.3.142. The last line of the TypeScript Agent SDK that ships the V2 session interface is 0.2.x. To get the final V2-compatible release, pin the major and minor version:

```bash
npm install @anthropic-ai/claude-agent-sdk@0.2
```

"Last included in 0.2.x" and "removed in 0.3.142" therefore describe a single boundary. The pin keeps functions such as `unstable_v2_createSession` available, but the V2 API is no longer supported, and the migration target is the `query()` API with its session options.